**`claude-fable-5` to `claude-fable-5-2`: the rename and the separate limit**

`claude-fable-5` is replaced by `claude-fable-5-2` when Messages API code migrates to Claude Fable 5.2. In Python the edit is one line:

```python
model = "claude-fable-5"  # Before
model = "claude-fable-5-2"  # After
```

The rename also moves requests onto a different rate limit. Claude Fable 5 shares one limit with Claude Fable 5.1, whereas Claude Fable 5.2 has a limit of its own. Look up your rate limits ahead of any production cutover.